**Adding tools without rewriting the conversation logic**

An application that supports several tools with the Claude API should be able to gain new ones while its core conversation logic stays as it is. Moving the name-to-function decision into one place achieves that: compare the requested name in `if`/`elif` branches and call the right Python implementation with unpacked arguments. That single place is a routing function, here named `run_tool`, dispatching to tool functions that the application defines.

```python
def run_tool(tool_name, tool_input):
    if tool_name == "get_current_datetime":
        return get_current_datetime(**tool_input)
    elif tool_name == "another_tool":
        return another_tool(**tool_input)
```